Agent teams and orchestrator-subagent are two multi-agent patterns that differ, in Anthropic's account, in worker persistence. An orchestrator spawns a subagent for one bounded subtask, and the subagent terminates after returning a result. Teammates, the workers in an agent team, stay alive across many assignments and accumulate context and domain specialization that improve their performance over time. The coordinator assigns work and collects outcomes but doesn't reset workers between tasks.